Creation order or update order decides which Compliance API request suits a legal hold on named custodians (the users whose chats are held) in Claude Enterprise. If update time matters, walk the organization-wide List chats results with `order_by=updated_at`, name no users, and pick out the custodians' chats. If creation order is what the export needs, look up the custodians' IDs with List organization users and add them to the request, for example as these cURL arguments:

```bash
  --data-urlencode "user_ids[]=user_01WxYzAbCdEfGhJkMnPqRsTu" \
  --data-urlencode "created_at.gte=2025-06-01T00:00:00Z"
```

The filter that accepts those IDs, up to 10 of them, is `user_ids[]`.